# When an SSH engine keeps an aging helper token

In a Claude Desktop SSH remote session, the Claude Code engine may hold a credential helper's token until it is refused, skipping the check that normally precedes user-started turns. One cause is a turn Claude starts on its own, so the token's lifetime should cover the span from the user's last message to the end of the final such turn. Another is an app restart since the engine began; the fix is a new session for the long turn. A third among these causes is `inferenceCredentialHelperTtlSec` at 120 seconds or less, so set it higher than 120.